**Readiness checklist before connecting to Claude Academy enrollments**

Work through these four checks before writing code against the Admin API endpoint that lists Claude Academy enrollments. An enrollment is one member's record in one course on Claude Academy, Anthropic's site of courses on using Claude.

**1. Confirm that the organization is eligible.** It must be a Claude Enterprise organization. If HIPAA readiness is enabled for it, stop here, because the endpoint isn't available in that case.

**2. Request a new key from the right person.** The endpoint needs an Enterprise Admin API key that carries the `read:academy` scope. The organization's primary owner creates that key in claude.ai. Ask for a new key, since the scope can't be added to one that already exists. Name the organization in your request too: a key reads only the organization in which it was created, so a company with two Claude Enterprise organizations needs a key from each.

**3. Decide where the key will live.** Whoever holds this key can read members' email addresses and course records. Put it in a secrets manager. Anthropic's sample code for the endpoint reads the key from the `ANTHROPIC_API_KEY` environment variable, so supply it there if you start from those samples.

**4. Update your tooling.** If you plan to call the endpoint through one of the client SDKs or through the `ant` CLI, install the latest version first. The requirement applies to whichever of these tools you use.

Sign off only when all four items have an answer: eligible organization, newly created scoped key, secrets manager entry and current SDK or CLI.